**Marking a job "done" too early, or missing a waiting call**

Two mistakes come from equating a quiet agent with a completed job in Claude Managed Agents. The first is closing a job that is really blocked on a `user.tool_confirmation` or a `user.custom_tool_result`, or paused at the session budget cap; these cases emit the same event as an agent waiting for its next `user.message`. The second is assuming that nothing needs a reply until that event appears, although with async tools a call can be waiting without it. The event in question is `session.status_idle`.